**Q: Once the number script in ib-check-deck comes back clean, is the number review finished?**

It is not finished. The `ib-check-deck` skill in the Pitch Agent plugin, from Anthropic's anthropics/financial-services repository, tells Claude to verify three more things beyond what its extraction script flags. Calculations must be correct: totals sum, percentages add up, and growth rates match the endpoints. The unit style must be consistent, with the deck choosing either $M or $MM and using it throughout. Time periods must also be aligned and explicitly labeled, so that FY (fiscal year), LTM (last twelve months) and quarterly figures are clearly distinguished. These checks are part of the skill's number consistency step.